**The `/work` volume in Binder Gauntlet's Route B**

`/work` is the mount point of the one PersistentVolumeClaim that every job uses in Binder Gauntlet's Route B on Kubernetes, which runs binder design GPU steps as batch jobs. If the cluster offers a ReadWriteMany storage class, the claim uses it, and pods may then land on any GPU node. Otherwise the claim is ReadWriteOnce and every pod is pinned to one GPU node with a `kubernetes.io/hostname` selector, which the cluster README considers fine for a first run. With the weights in the image, tens of gigabytes suffices.